To see what one Managed Agents thread consumed, retrieve it with the Claude API's beta Get Session Thread endpoint. The example response counts tokens in `input_tokens`, `output_tokens` and `cache_read_input_tokens`, and splits `cache_creation` into `ephemeral_1h_input_tokens` and `ephemeral_5m_input_tokens`. Under `server_tool_use` it counts `web_fetch_requests` and `web_search_requests`. A `list_cost` pairs a string `amount` with a `currency` like `USD`, and `active_seconds` is reported too. These fields make up the thread's `usage` object.